`-1` is the value that selects the server maximum for `tool_use_input_max_bytes` and `tool_result_max_bytes`, the truncation parameters for session transcripts in the Claude Platform Compliance API. The only other accepted input is a positive byte count, so `0` returns a 400 `invalid_request_error`. The rule is the same on both transcript endpoints:

```text
GET /v1/compliance/apps/sessions/local/{session_id}/messages
GET /v1/compliance/apps/sessions/remote/{session_id}/messages
```